**Q: Our chunking code converts words to tokens with a ratio we calibrated on a Claude model older than Opus 4.7. Safe to keep for Opus 5.6?**

A: Recalibrate it. Claude Opus 4.7 introduced the current tokenizer, the component that splits text into tokens, and fewer words fit in the same token count. On the current tokenizer, 1M tokens is roughly 555k words, or about 2.5M Unicode characters. Models from before it fit about 750k words in 1M tokens. An old ratio will therefore underestimate how many tokens your text takes up, and a document that looks as if it fits the 1M-token context window of Claude Opus 5.6 may not. All of these figures are approximations.